Kwame maintains a script that summarizes tool-permission changes for his organization. An earlier change to one server came with a legal statement attached, but later changes to that server show an empty list, and he wonders whether data is being lost.

An empty list is a normal result. In the Compliance API activity feed (`GET /v1/compliance/activities`), the `mcp_tool_policy_updated` activity records that the permission restriction for an MCP (Model Context Protocol) tool was set or cleared. Its optional `attestations` array lists the legal attestations given with that particular change, such as "safe_for_phi". The array is empty when the request carried none, and a server that already carries an attestation is not asked again. Kwame's script should therefore read `attestations` as describing that one change; an empty array does not show that the server lacks an attestation.